`/v1/environments`, along with `/v1/agents` and `/v1/sessions`, makes up the set of applicable endpoints in the data handling terms for Claude Managed Agents dreams. Those terms grant no HIPAA eligibility. They also grant no zero data retention (ZDR) eligibility, except for self-hosted Managed Agents under Legacy ZDR. Dreams are asynchronous jobs, in research preview on the Claude API, that produce a reorganized memory store from an existing store and past sessions.